**Who does what when Claude builds an app with Exotool**

The Exotool plugin, found in the Claude plugin marketplace, splits the building of a Progressive Web App (PWA) among three parties: the user, Claude and Exotool. Its listing describes the result as a secure, full-stack PWA made from a description.

| Party | Role |
|---|---|
| The user | Describes the app to be built |
| Claude | Designs the screens, the logic and the stored data, working in the user's Exotool account |
| Exotool | Compiles that design into the device-side code and the server-side code |

Design and compilation are therefore separate jobs. Claude is responsible for what the app shows, how it behaves and what data it keeps. Exotool turns those decisions into code for both the device and the server.

Previewing and deploying are also described differently in the listing. The live preview is tied to saving: every save updates it. Deployment carries a condition, since the complete code can be deployed on plans that include deployment.

As an illustration, consider a user who describes a simple reading-list app. Claude would design its screens, its logic and the data it stores in that user's Exotool account. Exotool would compile the design into device-side and server-side code, and each save would refresh the live preview. Deploying the complete code would then depend on whether the user's plan includes deployment.